**Can I make every teammate in a Claude Code agent team use one model, no matter what a prompt or a subagent definition asks for?**

Set `CLAUDE_CODE_SUBAGENT_MODEL_FORCE=1`, which requires Claude Code v2.1.257 or later. Normally, in the experimental agent teams feature, a model named in the spawn prompt comes first and the `model` in a subagent definition comes second. The variable removes both from consideration.

Two possibilities remain. If `CLAUDE_CODE_SUBAGENT_MODEL` is set to anything other than `inherit`, every teammate's model comes from it. Otherwise, every teammate gets the current model of the lead, the session that coordinates the team. Claude Code still checks the chosen model against any `availableModels` allowlist and substitutes another model when the allowlist blocks it.